The ASCII requirement in Claude Managed Agents applies to every domain placed in an `allowed_domains` or `blocked_domains` list on the agent toolset. Those lists restrict the `web_search` and `web_fetch` tools, a feature in Beta under the `managed-agents-2026-04-01` header. The requirement separates Managed Agents from the Messages API, which accepts Unicode entries in the same fields, though it recommends against them.